A data engineer named Wen watches Claude Code edit several configuration files by running shell commands. The commands finish, but she wants to know exactly which lines changed, and she would like that information to appear with the command's result instead of having to go looking for it afterward.

Claude Code 2.1.269 added this. The Bash tool is the tool Claude Code uses to run shell commands, and its result can now include a diff of the files that a Bash command changed. The diff applies when the Bash tool handles file edits. The setting for the feature is `bashEditDiffEnabled`, which is the name Wen looks for in her Claude Code settings. With it, the before-and-after of her configuration files arrives as part of the Bash tool result.